`{"cache_miss_reason": null}` is the value that the `diagnostics` field of a Claude API response takes when the cache diagnostics comparison had not finished at the time the response was serialized. Cache diagnostics compares a request with the previous one to find where the prompt diverged, and a response that starts very quickly can outrun that work. The result is inconclusive, and the next turn is the one to check.